The `budget` field of Update Session, the beta Claude Managed Agents endpoint on Amazon Bedrock (`POST /anthropic/v1/sessions/{session_id}`), can be unsupported by the service. In that case the request fails with a 400 error that names `budget`, even when the value is `null`, and nothing in the request is saved. Retrying does not help. To apply the other changes, send the request again without the field; the session's budget then stays as it was.

```json
{"title": "Claim 2291"}
```

This resent body applies the title change alone.